# Test Plan: Event Sequences a Workflow Run Tracker Must Survive

Before shipping code that follows dynamic workflow runs in Claude Managed Agents (beta, header `managed-agents-2026-04-01`), replay the five sequences below through it. A dynamic workflow run is work that a session's agent starts and spreads across many threads, and the client follows it only through `workflow_run.*` events on the primary thread's stream.

**Case 1: a failing run.** Feed `workflow_run.error`, then `workflow_run.status_ended` with `result.type: "error"` carrying the same error. Assert that the run is still tracked between the two events and is closed only by the second.

**Case 2: an error with no run.** Send `workflow_run.error` with `workflow_run_id` set to `null`. This is how the server reports a start it refused, so no run exists to update. The tracker should record the refusal without a failed lookup.

**Case 3: a slow or idle start.** Deliver `workflow_run.created` and then nothing for some time. The run must not show as executing, because `workflow_run.status_running` can come a while later. Repeat with `workflow_run.status_idle` as the first status event, which a run that is idle from the start might send.

**Case 4: an interrupt with missing events.** Omit the idle event for a pause that follows an interrupt, and omit the running event for the resume after one. Neither is guaranteed in that situation, so the tracker must accept a later event such as `workflow_run.status_ended` from whatever state it last recorded.

**Case 5: an unlisted phase.** Send `workflow_run.phase_started` with a `workflow_run_phase_id` that is absent from the `phases` list delivered on `workflow_run.created`. Today the id always matches a listed phase, but the API doesn't promise that. The expected label is the raw id, since the phase event has no name of its own and the lookup found none.